`BetaManagedAgentsUserCustomToolResultEventParams` carries a custom tool's output back to a Claude Managed Agents session (beta) in the C# SDK. It also answers a call that the client finds in its own records after reconnecting. If the output was stored, resend it. Otherwise send an error result saying that the outcome is unknown:

```csharp
await client.Beta.Sessions.Events.Send(session.ID, new()
{
    Events = [new BetaManagedAgentsUserCustomToolResultEventParams
    {
        CustomToolUseID = call.ID,
        Content = [new BetaManagedAgentsTextBlock { Text = "The outcome of this call is unknown." }],
        IsError = true,
    }],
});
```

The records must exist before reconnect logic is added: each call's ID is saved before the tool starts, and its output before sending, in storage that outlives the client.